From a few minutes, to several hours, to days at a time: that is the progression Anthropic describes for AI coding agents. The earliest ones fixed a bug, wrote a function or generated a test in a single shot. Full feature sets over several hours had arrived by late 2025. Anthropic expects 2026 to bring agents that build whole applications and systems, with people intervening minimally to give strategic oversight at key decision points. Its 2026 Agentic Coding Trends Report labels this Trend 3, "Long-running agents build complete systems."